`/change-request` belongs to the Operations plugin in Anthropic's GitHub repository anthropics/knowledge-work-plugins. The slash command creates a change management request that covers impact analysis, a rollback plan and approval routing.

```
/change-request
```

The user's part is to describe the change. In return the command delivers four items that are ready for approval: an impact analysis, a risk assessment, a rollback plan and a communication template.